# Design Note: Evaluation Infrastructure for a Production Claude Classifier

**Context.** Our support ticket classifier follows the Claude Cookbook guide "Classification with Claude" (May 19, 2024) and has so far been developed in a Jupyter notebook. Notebooks are well suited to exploration and quick iteration. A production system calls for sturdier evaluation than they provide.

**Principle.** Prompts are judged by measurement instead of intuition. The guide recorded accuracy after every change, which revealed which techniques helped and by what margin. Those techniques included RAG (retrieval-augmented generation, adding retrieved examples to the prompt) and chain-of-thought (reasoning written before the label).

**Requirements.** The guide lists five needs for production evaluation, and we adopt all of them:

1. Larger test sets, with hundreds or thousands of examples where the guide's notebook has only 68.
2. A/B testing of prompt variants that differ in phrasing, structure or approach.
3. Comparisons between Claude models, such as Haiku against Sonnet.
4. Regression detection, so that a prompt edit cannot lower accuracy unnoticed.
5. Version control that tracks prompt performance as the system evolves.

**Tool.** We will use Promptfoo, an open-source LLM evaluation toolkit that runs prompt tests automatically across many configurations. It is the tool the guide chose for moving past notebooks, with three prompts under test: Simple, RAG and RAG w/ CoT.

**Test rules.** Two properties of the guide's Promptfoo setup carry over. All configurations run against one shared test set, as all of the guide's ran against the same 68 examples, so that scores can be compared fairly. Grading is automatic: each prediction is compared with the ground truth label and marked pass or fail.